Take an organization on Claude Enterprise that added its own key in October 2026 and a project file uploaded on December 1, 2026. That file might not turn up in search until someone updates it. A file uploaded on December 20 falls outside the affected window. The dividing date is December 10, 2026: where a customer-managed encryption key (CMEK) was added before then, the window runs from key setup to that date.